# Troubleshooting: Model Settings on a Claude Managed Agents Agent

These entries cover the `model` config object, the form of the `model` parameter that holds `id` plus optional `effort`, `inference_geo` and `speed`. It is used with Claude Managed Agents, whose Create Agent endpoint in the Claude API is in beta.

**The inference region disappeared after an update.**
An update replaces `model` as a whole object, so a `model` sent without `inference_geo` clears the region that was stored. With the field unset, requests fall through to the workspace's `default_inference_geo`. To keep a region, include `inference_geo` again in the `model` object sent with the update.

**Effort stayed the same after an update that left it out.**
This is expected, and it differs from how `inference_geo` behaves. Omitting `effort` on update leaves the stored value as it was. Only on create does an omitted `effort` resolve to the default for that model. Changing the level on an existing agent means sending the new level explicitly.

**Creation was rejected with `"speed": "fast"`.**
Some models do not support `fast`, and invalid combinations are refused at create time. Drop the field or send `standard`, which is the default. Where `fast` is supported, it generates output tokens significantly faster and is billed at premium pricing.

**The balance of latency and reasoning depth is wrong for the task.**
Check the `effort` level. `low` favors latency over reasoning depth, `medium` balances the two, `high` favors reasoning depth, and `max` favors reasoning depth over latency. `xhigh` is extra-high effort, and not all models accept it.